A student building a homebrewing companion for macOS 27 wants a single proof that Claude can answer from Swift before designing any screens: one prompt in, one block of text out.

Claude for Foundation Models, a beta Swift package for Apple's Foundation Models framework, starts from the type `ClaudeLanguageModel`. The code creates one with a model name and a credential, gives it to `LanguageModelSession`, awaits `respond(to:)`, and reads the text from `response.content`:

```swift
import FoundationModels
import ClaudeForFoundationModels

let model = ClaudeLanguageModel(
  name: .sonnet5,
  auth: .apiKey(ProcessInfo.processInfo.environment["ANTHROPIC_API_KEY"] ?? "")
)

let session = LanguageModelSession(model: model)
let response = try await session.respond(to: "Outline a brew day for a pale ale.")
print(response.content)
```

The session is used exactly as with any other Foundation Models provider. The `.apiKey` credential suits development, with a Developer API key scoped to one workspace; a shipped app needs App Attest or a proxy on its own back end.